Chen maintains a control panel for a travel-planning agent whose child threads handle flights and hotels. He planned to open a separate watcher for every child just to show which ones are busy and which are waiting.

In Claude Managed Agents on Amazon Bedrock (beta API), two events cover this. `session.thread_status_running` signals that a session thread has begun executing, and `session.thread_status_idle` signals that a thread has yielded and awaits input. Each is emitted on the thread's own stream, and for child threads it is also cross-posted to the primary stream. Chen can therefore follow these two states for the children from the primary stream. Both types are valid filters on the List Events endpoint:

```
GET /anthropic/v1/sessions/{session_id}/events?types[]=session.thread_status_running&types[]=session.thread_status_idle
```